**With the tunnel chart's egress policy on, does leaving `mcpServers` empty block every MCP server? I assumed empty meant deny-all.**

It doesn't mean that. In the Claude Enterprise MCP tunnel Helm chart, with `networkPolicy.egress.enabled: true`, an empty `networkPolicy.egress.mcpServers` list allows all pods in the Helm release's namespace.

The first entry ends that default. From then on, being in the same namespace no longer gets a server allowed, so list each MCP server that you route to. Suppose you have two servers beside the tunnel pods and add a third in another namespace: the list needs all three. Whatever the list holds, the policy works only if the cluster's network plugin enforces NetworkPolicy.